**Q: My siege run left both result-so-far.md and proof.md. I take it proof.md is the one to rely on?**

Yes. In the math-proof plugin's siege skill, DIR/result-so-far.md (DIR is the run directory) is a copy made when the judge raises a proved goal to a more significant statement, kept for a user who stops the run at that point. If the file exists when the run ends, the skill has Claude tell the user three things about it. It holds the earlier result as the worker wrote it. It was checked only as far as the goal-change line, the recorded notice of that change, indicates. And proof.md, together with its Status section on what is and is not proved, supersedes it.